**Test plan for a session helper that supports async tools**

Our Python helper creates and loads Claude Managed Agents sessions. It can request async tools, which allow the agent to work on while tool calls are unfinished. The request under test is:

```python
session = client.beta.sessions.create(
    agent=AGENT_ID,
    environment_id=ENVIRONMENT_ID,
    async_tools={"type": "enabled"},
)
```

| Case | Input | Expected outcome |
|---|---|---|
| T1 | The call above, on a supported setup | The response has `async_tools` equal to `{"type": "enabled"}` |
| T2 | No `async_tools` field | The response has `{"type": "disabled"}` |
| T3 | Request body with `async_tools` set to `null` | 400 error |
| T4 | The call above, with an agent whose model lacks support | 400 with `error.details.error_code` of `"async_tools_unsupported"` |
| T5 | Load a session that another service created | The helper takes the mode from `async_tools` in the response |

**T3.** The helper must never express "off" as `null`. It drops the field or sends the disabled object.

**T4.** After this error the helper repeats the create without the field and notifies the user. Its message must not blame the model alone, because the same code is returned when async tools aren't offered to the caller or for the session's configuration.

**T5.** A self-hosted Claude Managed Agents server returns sessions with no `async_tools` field, so the helper needs a branch for its absence. Our Java, C# and PHP ports need extra care, since those SDKs throw an error on reading the field from such a server.

**Deliberately absent.** No case toggles the feature on a live session. The setting is create-only: a session made in T2 can never gain async tools through an update, and a session made in T1 can never shed them. A different mode requires a new session.